Channel plugins, which push messages into Claude Code sessions, can stop working for API-key users of an Anthropic Console account when the organization starts deploying managed settings. Such accounts get channels by default, but the presence of managed settings makes Claude Code block them. The fix is for the administrator to add `"channelsEnabled": true` to `managed-settings.json`. The key is managed-only, and setting it to `false` or leaving it out keeps channels blocked on these accounts.